Before a research group leaves a proof-hunting tool running for hours, its systems administrator asks what that tool is permitted to do. For the siege skill of Anthropic's math-proof plugin for Claude Code, the answer is in the frontmatter, the settings block at the top of its `SKILL.md`:

```
disable-model-invocation: true
disallowed-tools: WebSearch, WebFetch, AskUserQuestion
```

The web tools are switched off for the run, and the question-asking tool is disallowed in a skill that works unattended. The allowed tools are Read, Write, Edit, Glob, Grep and Agent, plus Bash calls to the skill's `scripts/ledger.py` script through `python3` or `python`. Other shell use is allowed for a fixed set of commands: `mkdir`, `cp`, `mv`, `cat`, `test`, `ls`, `wc`, `cmp`, `grep`, `printf` and `echo`.